Nobody at a sports-statistics site can say who changed the Claude agent's prompt last month. The agent and its runtime settings were created by a throwaway Rust program that lives on one laptop, and the team wants changes to be reviewed like any other code.

For Claude Managed Agents (beta), the recommended approach is to define agents and environments as version-controlled files and sync them with the `ant apply` CLI command. Agents are persistent and are referenced by ID, so their definitions are long-lived and suit a repository.

If the site has to create them from code instead, the Rust SDK (the `anthropic` crate) offers `client.beta().agents().create(params)` and `client.beta().environments().create(params)`. Two conditions apply in that case. The calls go in setup, and the `id` that each one returns is stored, so the running application refers to the existing agent and environment.